To save a few seconds, the team behind a concert-listings aggregator hands all of Claude's tool calls from a turn to a thread pool. Now venue searches sometimes submit while the search box is still empty, and sometimes the text lands nowhere.

The concurrency is the cause. When the browser use tool (`browser_toolset_20260801`) produces several member calls in one turn, the response has the same shape as parallel tool use, but the calls must be executed one after another, in the order they appear. Later calls usually rely on earlier ones. A `type` call needs the preceding `left_click` to have hit the search box, and a `key` call pressing Enter needs the typing to be finished.

The aggregator should replace the pool with a plain loop over the browser `tool_use` blocks in `response.content`, completing each action before starting the next and stopping execution at the first failure.